**Q: Our organization just got Verified status. Does that mean our Claude plugin directory plugin can pull packages from npm and PyPI however we like?**

Verified status lets a plugin run packages from npm or PyPI, but pinning rules come with it:

- **npm:** use an exact version, such as `npx -y <package>@1.2.3`.
- **Python:** use `uv run` with `--locked` or `--frozen`, and commit a `uv.lock`.
- **Hooks, skills, and scripts:** a lockfile is required as well, since an exact version alone isn't enough there.

Being Verified doesn't override the validation report in the developer portal. A finding marked **Blocking** still stops the submission. Two examples are a `node_modules` folder sitting beside `package-lock.json` and a `package-lock.json` that contains Git conflict marks.